Having Claude use Mac apps in the background became possible for Pro and Max subscribers with a beta that Anthropic announced on September 2, 2026. The capability applies in both Claude Cowork and Claude Code. Anthropic calls it Background mode for computer use, where computer use means Claude operating apps through actions such as clicking and typing.